Before his team adopts a new analytics integration, an engineering manager at a subscription meal service likes to see its full surface area. He asks how many separate actions it exposes to Claude and roughly what kinds they are.

The Contentsquare plugin's page in the Claude marketplace lists 21 tools. Six begin with "compute", such as `computeFunnel` and `computeSiteMetrics`. Five rank errors, pages or page groups, including `getTopErrorsByImpactOnGoal` and `getTopPagesBySessionsWithErrors`. Three are search tools, for example `searchGoals`, and four are recommendation tools, for example `recommendSegments`. The remaining three are `getPageGroupsForMapping`, `list-projects` and `submitMcpFeedback`. Contentsquare describes itself there as an experience analytics platform for digital businesses, and the listing says users ask Claude natural language questions about their analytics.